**The Description-Discernment loop in small business research**

Claude Academy's AI Fluency for Small Businesses course contains a lesson on researching with AI, and that lesson has two learning goals. The first is to use Description skills to write prompts that direct AI to gather and synthesize information relevant to the owner's small business. The second is to use Discernment skills to evaluate the resulting research for accuracy, relevance and appropriateness before acting on it.

Description is the skill of communicating a vision so that the model can act on it. The course sums it up as telling the AI what good looks like, and the means is prompting that is clear, specific and well structured. Discernment is the matching skill on the receiving side, where the user judges what came back.

These two skills run in a tight cycle called the Description-Discernment loop, which has four moves:

1. The user describes what they want.
2. The model responds.
3. The user discerns what in the response is useful.
4. The user describes again, more sharply this time.

Two further skills bring the course's total to four. Delegation comes before the cycle and sets the stage for it, while Diligence comes after and closes it. The course calls Delegation and Diligence the outer loop, and the lesson that follows the research lesson explores that outer loop by analyzing data with AI.

The research lesson includes a seven-minute video, "Refining with AI," in which Mak, CEO of MAKS Enterprises TIPM Rebuilders, demonstrates the Description-Discernment loop and shows how he worked with AI using his domain expertise and judgment.